A caterer asks Claude to look over a venue agreement she was sent for e-signature, but she has never linked her signing account to Claude. She wonders whether the review is stuck.

The contract-review skill in Anthropic's Small Business plugin plans for this. It normally pulls contracts through the DocuSign MCP connector, and it has a fallback for two conditions: DocuSign is not connected, or the envelope is not found. In either case the skill tells Claude to respond with this message:

```
"DocuSign isn't connected — paste the contract text or attach the file directly."
```

The caterer therefore has two ways forward. She can copy the agreement's wording into the conversation, or she can attach the file itself. This matches the plugin's README, which says every skill still works with no tools connected, including from an uploaded PDF.